**Q: There's a "Project coordinator" toggle in our Team plan's admin settings, and it's already on. Nobody here touched it. What is it, and are we stuck with it?**

Project coordinator is the role Claude takes in a project. In Projects, a public beta feature, you tell Claude what needs doing in one ongoing conversation, and it starts a thread for each task.

Finding it enabled isn't a sign that someone changed it: on a Team plan, the **Project coordinator** setting can be on by default. It can also be turned off. The toggle is at **Organization settings > Projects**. It is the last of three settings that an Owner needs on for Projects, after **Cloud sessions** and **Chat and Cowork unified**.